**Worked example: closing out a cost-reduction search**

Consider a hypothetical team migrating a Claude-powered app to a current model, with the goal of lower cost at equal or better quality on its eval. The team tracks an incumbent (its best configuration so far) and a noise band (the range of run-to-run variation in eval results).

*Prompt editing.* The round 1 variant beats the incumbent by more than the noise band and replaces it. The round 2 variant lands inside the band. So does the round 3 variant. That makes two consecutive variants that failed to beat the incumbent beyond the noise band, which is the stopping rule, so the team ends prompt work. It has also reached the cap of about 3-4 rounds per model.

*An effort question.* One engineer notes that a single case passed at a lower effort level and suggests adopting that level. The team declines to decide on one case. Failures at lowered effort move between runs, so it asks for aggregate non-inferiority over multiple runs: overall quality no worse than the incumbent's.

*The ending.* The team runs the joint confirm, which tests the combined configuration against its gates, the criteria it must pass. Had it passed, the configuration would ship. In this example it fails. The team reports the best gated configuration, states plainly that the joint confirm failed, and does not re-search on the confirm data.